**Stopped servers that stay stopped under autoscaling**

With autoscaling in use, the stopped servers of a self-hosted Claude Managed Agents deployment on Kubernetes don't come back through an ordinary upgrade after a database restore; starting them takes the two steps of the "Autoscaled servers" procedure. At this stage sandboxes must remain off, which rules out upgrading the sandbox chart. Ready servers also don't excuse a command that reported failure, so resolve any failure first. The command in question is `helm upgrade`, pointed at the server chart only.